# One endpoint, three routes: what changes for Create Workspace on Google Cloud

Create Workspace is a beta organization endpoint of the Claude API, with the method and path `POST /v1/organizations/workspaces`. It can be reached directly, through Claude Platform on AWS, or through Google Cloud (Anthropic managed). Comparing the three example requests shows which parts depend on the platform.

| Route | Host | Credential |
|---|---|---|
| Direct Claude API | `api.anthropic.com` | `Authorization: Bearer $ANTHROPIC_API_KEY` |
| Claude Platform on AWS | `aws-external-anthropic.$AWS_REGION.api.aws` | AWS credentials through curl's `--aws-sigv4` and `--user` options, with an `x-amz-security-token` header |
| Google Cloud (Anthropic managed) | `claude.googleapis.com` | `Authorization: Bearer $(gcloud auth application-default print-access-token)` |

The Google Cloud route differs in its path as well as its host. Where the other two routes put `/v1/organizations/workspaces` straight after the host, Google Cloud first inserts `/v1/projects/<Google Cloud project>/locations/global/claudeOrganization/invoke`. The project comes from `ANTHROPIC_GOOGLE_CLOUD_PROJECT`, and the location is `global`.

Authentication on Google Cloud keeps the bearer header of the direct route but fills it differently: a Google Cloud access token takes the place of `$ANTHROPIC_API_KEY`.

The request body stays constant. All three examples send this JSON:

```json
{
  "name": "Workspace Name",
  "display_color": "#6C5BB9",
  "external_key_id": "ekey_01SDCCSbTxrXDpWc1phhtcfK",
  "tags": {
    "env": "prod",
    "team": "platform"
  },
  "user_profile_id": "uprof_01SDCCSbTxrXDpWc1phhtcfK"
}
```

One field needs care on any route. The optional `external_key_id` names a customer-managed encryption key (CMEK) configuration, and setting it requires CMEK to be enabled for the organization. It is write-once: an attached key cannot be detached or replaced. On Claude Platform on AWS, the value for an AWS KMS key is the key's ARN.